**Fixing where inference happens, with room for exceptions**

An agent in Claude Managed Agents can run its model inference in one chosen geo while a particular session runs in another. The agent's choice is written into its `model` object at creation time, and the exception is made as an override for that one session. Both have been possible since August 7, 2026, through the setting named `inference_geo`.